Elena, a QA engineer, finds her Claude Code `/` menu cluttered with skills she rarely touches. She has considered deleting them, though she wants to keep them for later.

The `/skills` command lists available skills and controls their visibility. Typing filters the list by name, description, or source. Pressing `t` sorts by token count, which helps her spot the large ones. `Space` or `Enter` cycles the selected skill's visibility to Claude and the `/` menu, and `Esc` saves and closes.

Some entries won't respond to cycling. Claude Code doesn't allow it for plugin skills, for skills whose frontmatter sets `disable-model-invocation: true`, or for skills with a `skillOverrides` entry in managed settings or the `--settings` flag. If one of Elena's skills won't change, she checks whether it belongs to one of these three groups.